A value such as a version number can be given a regex shape in Claude structured outputs:

```json
{ "type": "string", "pattern": "^\\d+(-\\w+)?$" }
```

This matches digits followed by an optional suffix, using a group, the classes `\d` and `\w`, and the quantifiers `+` and `?`. All are supported by the `pattern` keyword, along with `*`, simple `{n,m}` cases, `[]`, `.`, and `\s`. Anchoring with `^...$` gives a full match, and partial matching is available too. Certain schema rules are different on Claude 5.5 and earlier models.